# Worked example: a quiet check with no feeds configured

Suppose a compliance lawyer uses the regulatory-legal plugin from Anthropic's claude-for-legal repository and says "check the feeds", which triggers the reg-feed-watcher skill. Her file at `~/.claude/plugins/config/claude-for-legal/regulatory-legal/CLAUDE.md` names a regulator to watch and sets a materiality threshold (her rule for what matters), but its feed configuration still reads `[PLACEHOLDER]`.

Under the skill's instructions, Claude reports that one gap by name and says nothing about the two populated settings. The pull uses the Federal Register API alone, and this note is appended:

> "This output used only the free Federal Register API because your configuration doesn't list direct RSS or paid feeds. Add feeds with `/regulatory-legal:cold-start-interview --redo` or by editing `~/.claude/plugins/config/claude-for-legal/regulatory-legal/CLAUDE.md`."

Having neither TR nor CourtListener does not block the check. The skill treats free feeds as its baseline and paid feeds as added depth.

Assume the pull returns four items, all classified FYI, the tier below "review-worthy" and "always material". The skill's template for a run with nothing above FYI is "All quiet. [N] FYI items, nothing needing attention." Filled in, it reads:

> All quiet. 4 FYI items, nothing needing attention.

The skill also directs Claude to close with the next-steps decision tree from the `## Outputs` section of that CLAUDE.md. Its five default branches are draft the X, escalate, get more facts, watch and wait, and something else. Claude is told to adapt them to what the run produced, since they are a starting point and not a lock-in. The lawyer then picks the option.